A maker of math worksheet generators wants a side-by-side trial of four models, Claude Fable 5.2, Claude Mythos 5.2, Claude Opus 5.6 and Claude Opus 5.5, each writing at its quickest rate. The first plan stitched together accounts on several platforms, which made the timing results awkward to compare.

The quicker rate is fast mode, requested with `speed: "fast"` on a Messages API call and worth up to 2.5x higher output tokens per second at premium pricing. One platform has it available for all four models through the Messages API: Claude Models on Google Cloud (Anthropic managed). The similarly named Claude Models on Google Cloud (Google managed) offers the same set without Claude Opus 5.5, and the Claude API does not list Claude Opus 5.6. The trial should measure output rate, since time to first token is not what fast mode improves.